**Could you walk me through a working TypeScript approval hook for the desktop tools, including how it's wired in?**

In the beta computer toolset (TypeScript and Python Claude SDKs), `confirm` takes a `BetaComputerConfirmContext`. Its `member` is the tool's name:

```typescript
import type { BetaComputerConfirmContext } from "@anthropic-ai/sdk/helpers/beta/toolsets";

const ASK_FIRST = new Set(["type", "key", "hold_key"]);

async function confirm(ctx: BetaComputerConfirmContext): Promise<boolean> {
  if (!ASK_FIRST.has(ctx.member)) {
    return true;
  }
  return askUser(`Allow the "${ctx.member}" tool with this input?\n${shown(ctx.input)}`);
}

const desktop = new MyDesktop(display, { confirm });
```

You supply `askUser()`, which asks a person, `shown()`, which prepares the input for display, and the `MyDesktop` driver class. Any tool outside `ASK_FIRST` is approved, including tools that you add later. Python uses `context.member`, `context.input.to_dict()`, your own `ask_user()`, and `MyDesktop(display, confirm=confirm)`.